`troubleshooting/windows-message-loop.md` is the guide in the zoom-meeting-sdk-windows skill that explains why Zoom Windows Meeting SDK callbacks fail. According to the skill, which is part of the partner-built Zoom plugin in anthropics/knowledge-work-plugins, callbacks do not fire when the application has no Windows message loop. The skill flags the topic as "CRITICAL" and remarks, "This was the hardest issue to diagnose!"